The queue job is the part of the pull request review crew's `review.yml` (`pr-review-crew` in anthropics/claude-quickstarts) that runs in a GitHub merge queue and answers for the check `review-crew / people`. It passes that check on the queue's commit only if the pull request's own people check passed on the same head and was set by the same app. In any other case it fails the check, and the queue drops the pull request with a reason. Pull requests from forks always fail, as do those whose people check lacks the crew's own title. In observe mode the job sets nothing.